"Will I make payroll next month?" is the quick-start example for a skill that forecasts a business's cash over 30, 60 and 90 days. The same skill is intended for users who say "cash crunch," bring up "runway," or ask "will I make payroll" or "forecast my cash flow." That skill is cash-flow-snapshot, one of the skills in Anthropic's Small Business plugin.